**Dropping the `anthropic-skills:` prefix from displayed skill names**

When no other command uses its short name, a skill synced from claude.ai is listed under that short name and not as `anthropic-skills:<name>`. Claude Code 2.1.281 introduced this display in four places. They are the Installed list of `/plugin`, the `/context` command, the `/skills` command and the `/` menu.